**Even a public authorization server can fail for a tunneled MCP server**

If its source-IP allowlist blocks Anthropic's outbound IP addresses, a public OAuth authorization server causes sign-in from Claude Enterprise to fail. A private server usually fails too, since it tends to list internal hostnames. By default, Claude takes its URLs from that server's metadata plus the MCP server's `/.well-known/oauth-protected-resource` document. For either failure, MCP tunnels offer two methods: putting the URLs in a connector setting, called Tunnel OAuth configuration, or publishing separate browser and tunnel hostnames, called split metadata. Carry out one of them, not both.